**Q: I assumed the advisor always needs a version number equal to or higher than the executor's. So Claude Opus 5 advising Claude Opus 5.6 would be rejected, right?**

That pair is accepted. With the Claude API's advisor tool (beta), where the executor runs the task and the advisor gives it guidance, version order doesn't decide validity. Claude Opus 5, Opus 5.5, Opus 5.6, Fable 5 and Mythos 5 form a group in which each model can advise any of the others.

You can therefore set `claude-opus-5` as the advisor for a Claude Opus 5.6 executor, or for a Claude Fable 5 executor. Those five executors do reject every Sonnet model, every Haiku model and the Opus 4.x models, with a `400 invalid_request_error`.